**We're building a SaaS product where each customer uploads their own Skills through the Claude Skills API. How do we keep customers apart?**

Create one workspace per tenant. For custom Agent Skills, the uploaded folders of instructions and scripts that extend Claude, isolation happens at the workspace level, so a dedicated workspace gives each customer's Skills hard isolation from all other customers. A shared workspace would not do this, since any API key with access to it can read, use and delete all of its custom Skills. By default an organization can have 1,000 workspaces at most. Check cloud access rules first if you run on a cloud platform: on Claude Models on Google Cloud (Anthropic managed), an IAM role covers every workspace in the project.